The origin of an Access Transparency transparency log (beta) is the string `axt.anthropic.com/<organization UUID>`, which names the log in each signed checkpoint. A verifier builds this string itself and does not copy it from an API response. The UUID comes from the Organization page of the Claude Console at `platform.claude.com/settings/organization`. The Compliance API Activity Feed serves the identical value as `organization_uuid`, yet the Console is the place to get it: the value is what makes a checkpoint yours, so it must not come from the API under verification.